**Q: I enabled prompt caching, and now `input_tokens` in my Messages API response says 4, although I sent thousands of tokens. Is the count broken?**

The count is correct, but `input_tokens` covers only the tokens that weren't cached. The response's `usage` field gives three token counts, and together they add up to all the text your app sent in the request:

- `cache_read_input_tokens`: read from the cache
- `cache_creation_input_tokens`: written to the cache
- `input_tokens`: not cached

As an example, the second turn of a conversation about a long paper might show 14,050 tokens read, 680 written and 4 not cached. Adding the three gives 14,734 tokens, the size of what was sent.